Fifty thousand peaks is the default ceiling on ATAC features in the bio-research plugin's complete MultiVI pipeline. A dataset at or below that number keeps all its filtered peaks; a larger one is ranked with `np.argsort` on accessibility summed across cells, and only the top peaks stay. Ahead of that check, peaks are filtered and the matrix is turned into zeros and ones:

```python
sc.pp.filter_genes(adata_atac, min_cells=10)
adata_atac.X = (adata_atac.X > 0).astype(np.float32)
```

The binarized matrix ends up in `layers["counts"]`. The ceiling is the `n_top_peaks` argument of `analyze_multiome` in the scvi-tools skill's MultiVI reference.